`ANTHROPIC_API_KEY`, when set in your shell, doesn't always stop the Claude Code VS Code extension from asking you to sign in. One option is to sign in with your Claude account. To use the key instead, install the standalone Claude Code CLI, run `claude` in the shell where the variable is set, and approve the key. Then quit VS Code and launch it from that same shell so that it inherits the variable:

```bash
claude
code .
```

Approve the key in `claude` and quit VS Code before running `code .`.